**Test plan: edge cases for a Python executor of computer use calls**

The code under test receives a Claude API response from a request that declares `computer_toolset_20260801`, runs the member tool calls in it and returns one `tool_result` per call. Several calls in one turn are called a batch action.

**Case 1: order.** Feed in `left_click`, `type`, `screenshot`. All three should run in that sequence, and three results should come back.

**Case 2: click with no position.** Send `left_click` with an empty input. Because `coordinate` is optional for this member, the handler should read `tool_input.get("coordinate")` and click at the cursor's current position. An error here is a bug.

**Case 3: click off the screen.** Send a coordinate beyond the display bounds. Expect `is_error` to be true and a message stating the problem. Repeat with a failed screenshot capture and with an action that fails to run, since all three use the same error shape.

**Case 4: handler exception.** Make `handle_computer_action`, the function that dispatches on the member name, raise. The exception should be caught by this pattern:

```python
try:
    result["content"] = handle_computer_action(block.name, block.input)
except Exception as err:
    result["content"] = f"Error: {err}"
    result["is_error"] = True
    failed = True
```

Check the `Error: ` prefix, the `is_error` value and the `failed` flag.

**Case 5: failure in the first of three calls.** The second and third handlers must never be invoked, because Claude planned those actions on the assumption that the first would succeed. The executor should still return three results. The last two should have `is_error` set to true and this exact content:

```python
NOT_EXECUTED = "Not executed: an earlier computer action in this turn failed."
```